**Code review: setup cells for a Claude ticket classifier**

A teammate submitted the opening notebook cells of a Python project that follows "Classification with Claude", the Claude Cookbook guide of May 19, 2024, on classifying insurance support tickets with the Anthropic Python SDK.

```python
%pip install -U anthropic pandas

import os
import anthropic
import pandas as pd

MODEL = "claude-haiku-5-5"
client = anthropic.Anthropic(
    api_key=os.getenv("ANTHROPIC_API_KEY"),
)

train_df = pd.read_csv("./data/train.tsv", sep="\t")
```

**Comment 1: the install line is incomplete.** The guide installs six packages. Please match it:

```python
%pip install -U anthropic voyageai pandas numpy matplotlib scikit-learn
```

**Comment 2: the client is correct.** The model name matches the guide's. Passing `api_key` is harmless but not required, because taking the key from the `ANTHROPIC_API_KEY` environment variable is the default. `client = anthropic.Anthropic()` does the same job.

**Comment 3: the test set is missing.** Only `./data/train.tsv` is loaded. Its 68 labeled examples serve retrieval-augmented generation (RAG), in which similar training tickets are retrieved and shown to Claude as context. Evaluation uses the 68 examples in the other file, so add:

```python
test_df = pd.read_csv("./data/test.tsv", sep="\t")
```

**Comment 4: plan the evaluation loop.** The guide's method iterates over the test queries, runs each one through the classification function, and compares the predicted category with the expected one. That comparison measures how effective the system is and shows where it needs improvement.

**Comment 5: record where the data came from.** Claude 3 Opus synthetically generated the problem definition, data and labels, so the write-up should describe the tickets as synthetic.